After each change to a user profile's Google key or bucket settings, Yuki wants her deployment log to record which profile was touched and when. She is about to write a parser for the reply and needs its shape.

Update Google-Managed Data Controls, the Claude API beta endpoint at `POST /v1/user_profiles/{user_profile_id}/providers/google/data_controls`, answers with a `BetaGoogleManagedDataControls` object. That object represents the profile's encryption key and storage bucket settings for Claude on Google Cloud's Agent Platform. The example 200 response includes these top-level values:

```json
{
  "bucket_label_value": "2f6d8c3a-91b4-4e57-8a0c-d5e1f7b3a924",
  "type": "google_managed_data_controls",
  "updated_at": "2026-08-30T09:14:03Z",
  "user_profile_id": "uprof_011CZkZCu8hGbp5mYRQgUmz9"
}
```

Two nested objects, `cmek` and `storage`, are trimmed from the excerpt above and complete the example response. For her log line, Yuki reads `user_profile_id` and `updated_at`.